Full orchestration, routing-focused and hybrid coordination are the three implementation variations of hierarchical multi-agent systems listed in Anthropic's guide "Building Effective AI Agents". In a hierarchical system a supervisor agent directs specialist agents. Full orchestration systems maintain complete supervisory control over user interactions and task execution. Routing-focused implementations specialize in delegation decisions and may hand off user communication to the specialists. Hybrid coordination approaches involve supervisors selectively, based on task complexity. The three differ in how they balance coordination overhead with response quality.